A freelance consultant opens a write-up of a before-and-after agent experiment, looks for the numbers, and finds none on the page. In the support-desk example of Anthropic's `anthropics/single-agent-loop-kit` repository, that is because the measured results were removed from the write-up after the 2026-10-08 run. The recorded logs remain, and the kit's comparison script prints the results from them.

He changes into `examples/support-desk` and runs:

```bash
python3 ../../skill/scripts/compare.py example-run/results baseline v1
```

The first argument, `example-run/results`, is the folder of recorded results. `baseline` is the system as it started, and `v1` is the returns fold, in which the returns subagent was folded into the main agent. The paths are relative, so the command has to be run from `examples/support-desk`. The printed comparison covers the twelve tasks, t01 to t12, that the run was scored on.